**Before I start using GetSearchablePDF in Claude, I'd like to confirm something. My understanding is that it doesn't hang on to my files for long and doesn't train on them. Is that accurate?**

That matches what the GetSearchablePDF listing in the Claude marketplace says. According to the listing, "Files and their searchable versions are deleted after 60 minutes and are never used for training." The deletion covers both sides of the job: the file you uploaded and the searchable copy that the connector produced by adding a text layer. Because the searchable version is also removed after 60 minutes, use its Download button in the conversation panel within that window if you want to keep it.